**Q: We have a few new hires starting and I'm reshuffling departments at the same time. Can Claude help with the people side of Pliant, or is the connector only about cards and expenses?**

The people side is included. Among the six key feature areas of the Pliant connector for Claude is one called Members and teams. It lets you invite members, update members, and organize teams and budgets in Pliant, the corporate card and spend management platform. For your case, that covers inviting the new hires and reorganizing the teams. These actions stay within your existing Pliant permissions, and Pliant's listing in the Claude marketplace says that changes require your approval.